**`task_budget` and repeated messages**

`task_budget` counts a message one time, no matter how often the client resends it within an agentic loop. The field sets an advisory token allowance in `output_config` on the Claude API and is in beta under `task-budgets-2026-03-13`. Anthropic's three-request audit example shows the effect: the original user message traveled in all three requests and the first assistant message in two, yet each was counted once. A client-side tally of tokens sent can therefore differ from the budget that the server is tracking for the loop.